The memo produced by `oss-review`, the open source license compliance skill in Anthropic's `ip-legal` plugin (claude-for-legal repository), follows a set order. It starts with the work-product header. After that come the bottom line, top-of-memo flags, and per-package blocks grouped by severity. A jurisdiction note follows, then an outbound check if one applies, and finally approval routing.